Local session transcripts in Claude Enterprise organizations depend on the Compliance API being on. While it's off, transcript content isn't captured. When the organization turns the Compliance API back on, capture resumes from that point and doesn't reach backward. Content that went uncaptured during the off period can't be recovered later, so re-enabling the API doesn't fill in the missing local session transcripts.